**I assumed OAuth pushed authorization requests were always form-encoded. How should the body look for signing in with Claude? Python, please.**

Send JSON in a `POST` to `https://auth.claude.com/v1/oauth/par`. A pushed authorization request delivers the sign-in values from your back end rather than through the browser. No SDK covers `auth.claude.com`, so this uses `httpx`:

```python
response = httpx.post(
    "https://auth.claude.com/v1/oauth/par",
    json={
        "response_type": "code",
        "client_id": CLIENT_ID,
        "redirect_uri": REDIRECT_URI,
        "scope": "openid email",
        "state": state,
        "nonce": nonce,
        "code_challenge": code_challenge,
        "code_challenge_method": "S256",
        "client_assertion_type": JWT_BEARER,
        "client_assertion": client_assertion(),
    },
)
```

Here `client_assertion()` is your function that returns the short-lived JWT from your identity provider, and `JWT_BEARER` is your constant for the assertion type. Public clients drop the last two fields. Signing in with Claude is a Beta Service, so parameters can change during the beta.